**Design note: tool descriptions and schemas in a Claude support agent**

A tool definition sent to the Claude API has a `name`, a `description` in plain language and an `input_schema` that lists the parameters. The Claude Cookbook customer service agent recipe, published April 3, 2024, concludes that clear descriptions and schemas are what let Claude understand the available tools and use them effectively for customers. Its Python code (the `anthropic` library, model `claude-opus-5-5`) defines the cancellation tool as follows:

```python
{
    "name": "cancel_order",
    "description": "Cancels an order based on the provided order ID. Returns a confirmation message if the cancellation is successful.",
    "input_schema": {
        "type": "object",
        "properties": {
            "order_id": {
                "type": "string",
                "description": "The unique identifier for the order to be cancelled.",
            }
        },
        "required": ["order_id"],
    },
}
```

The recipe's recorded output shows this definition at work. Given "Please cancel order O1 for me.", Claude wrote a text block ahead of its tool call, with reasoning wrapped in `<thinking>` tags. Each step matched something concrete. It named `cancel_order` as the relevant tool, which corresponds to the description. It noted that the tool needs `order_id`, the one entry in `required`. It then confirmed that the user had provided "O1". The call that followed went to `cancel_order` with the input `{"order_id": "O1"}`, a value taken from the request itself.

The definition matters more as the agent grows. All data in the recipe is simulated, and it suggests two extensions: connecting the tools to an actual customer database and order management system, and adding tools for a wider range of customer service tasks. Each added tool needs a description and schema as specific as the one above.